Four tasks make up the language-specific Claude Managed Agents (beta) docs in the `claude-api` Agent Skill: creating persistent agents, starting sessions, streaming events, and handling tool confirmations. These docs exist for Python, TypeScript, C#, Go, Java, PHP, Ruby, and cURL. Alongside them, the skill documents deployment constraints, a term that refers to which platforms support Managed Agents.